**Does "Archive anyway" keep my uncommitted edits?**

*Claude Desktop asked about uncommitted changes when I archived a Code tab session with a worktree. I assumed "Archive anyway" just skips the warning and leaves the files alone. Right?*

No, **Archive anyway** discards those uncommitted changes. To keep them, cancel the prompt and commit first.

One case can come with no prompt at all. When the only changes in the worktree (the session's isolated copy of the project) are untracked files, Desktop can delete them without asking once a pull request that Claude opened in that session merges. Commit the untracked files you care about before that merge happens.